Priya leads a four-person payments team. For a few weeks, a check on their GitHub pull requests has been saying who it thinks should sign off, without stopping anything, and she wonders when to let it count.

That check is Claude Approvals, which reports who still has to approve a pull request, and her policy is in observe mode. The signal to move on is agreement: enforce the policy once the **Claude Approvals** check titles seen in observe mode match what her reviewers actually decide. So Priya compares each title, which starts with **(observe mode)**, against the decisions her team made on the same pull requests.

Enforcement changes two things. The check becomes able to block a merge, and Claude can approve pull requests wherever the policy allows it.